The `cma-dispatcher` Deployment, which manages sandboxes, is stopped before the servers in a Kubernetes redeploy of an old self-hosted Claude Managed Agents release. Run these per environment, with its namespace after `-n`:

```bash
kubectl -n cma scale deployment cma-dispatcher --replicas=0
kubectl -n cma wait --for=delete pod -l anthropic.com/role=dispatcher \
  --field-selector=status.phase=Running --timeout=2m
kubectl -n cma delete pod -l anthropic.com/role=sandbox
```

Then stop the servers, with `$server` holding the server Deployment's name:

```bash
kubectl -n cma-server scale deployment/$server --replicas=0
kubectl -n cma-server wait --for=delete pod -l anthropic.com/role=server --timeout=90s
```